**Confirming that the tutorial weather tools get called**

To see whether Claude for Desktop is really using the weather server you built by following the MCP (Model Context Protocol) server tutorial, type a natural question about a US place. "What are the active weather alerts in Texas?" is one suggested prompt, and "What's the weather in Sacramento?" is another. A working setup leads the app to call tools from the server registered under the name `weather`. Pick American locations for the check: a question about a city abroad will not work, because the server relies on the US National Weather Service.